By default, Claude Code fetches your claude.ai MCP connectors on its own. To switch all of those connectors off, add one Boolean to a user, project, local or managed settings file. MCP servers supplied explicitly through `--mcp-config` are outside its reach. The key is `disableClaudeAiConnectors`, whose default of `false` you change to `true`:

```json
{ "disableClaudeAiConnectors": true }
```